**Why provider settings lock after a workspace attaches**

Data that has already been encrypted still has to be decrypted later, and decryption relies on the external key config. For that reason, the Claude API treats a config's provider fields as effectively immutable from the moment any workspace references it. The rule applies to CMEK external key configs, which belong to the organization and appear as the beta `BetaExternalKey` object returned by `GET /v1/organizations/external_keys/{external_key_id}`.